**erpInvoices, erpBills and subTransactionToInvoiceMatchSuggestions**

`erpInvoices` and `erpBills` are the TRES queries through which the `tres-invoice-bill-matching` skill, in the TRES Finance plugin for Claude Code, fetches invoices and bills from the connected ERP accounting system. Each of the two returns its records with embedded match suggestions. A third query, `subTransactionToInvoiceMatchSuggestions`, provides pre-computed suggestions that pair a sub-transaction with an invoice, a sub-transaction being the ledger record that the skill matches to an invoice or bill.